**Handling a complicated request to Claude**

When a task for Claude has many parts, the prompt should lay those parts out separately. A user who wants help with a research essay could ask Claude first to outline the argument, then to draft each part of the outline, and finally to write a conclusion. Dividing the work this way applies the prompting principle of breaking complex requests down into substeps, and it is meant for requests that are complex.